A platform engineer runs her company's workloads in a different AWS region from the demo she forked. She wants the job that launches the agent to read its region and target from repository settings.

LEARNINGS.md in Anthropic's archived riv2025-long-horizon-coding-agent-demo describes these fixes for the `agent-builder.yml` workflow, whose hardcoded values break any new deployment. She moves `AGENTCORE_AGENT_ID`, the AgentCore runtime ID, to a GitHub Actions repository variable under `Settings → Variables → Actions` and references it as `${{ vars.AGENTCORE_AGENT_ID }}`. She changes the top-level region:

```yaml
AWS_REGION: ${{ vars.AWS_REGION }}
```

In the `invoke_agent.py` call, `--region us-east-1` becomes `--region ${{ vars.AWS_REGION }}`, and `${{ env.AWS_REGION }}` is an accepted alternative. The hardcoded ARN is replaced with one built from variables:

```bash
--agent-arn "arn:aws:bedrock-agentcore:${{ vars.AWS_REGION }}:${AWS_ACCOUNT_ID}:runtime/${{ vars.AGENTCORE_AGENT_ID }}"
```

`AWS_ACCOUNT_ID` comes from another repository variable or is derived at runtime.